**Same agent definition, different abilities on another server**

An agent that searched the web and delegated work on Anthropic's hosted Managed Agents service may do less on a self-hosted Claude Managed Agents server. If it can't search or fetch, check that web tools were turned on. If handing work to other agents is restricted, look for server settings that limit or disable dynamic workflows, a part of multiagent orchestration. If a particular web tool is absent, or a field in the agent's definition doesn't carry over, look at the server's inference provider, on which both depend.